Years ago, the cloud team at a fleet-maintenance software vendor restricted which outside domains could be granted access to its Google Cloud resources. A product engineer now plans to offer Claude to trucking companies, with retained prompts and responses stored in the vendor's own bucket, and wonders whether that old restriction matters.

It does. The feature is Enterprise Frontier Safeguards (EFS), in beta (Preview on Google Cloud), on Claude Models on Google Cloud (Google managed). Two Google Cloud controls can block EFS setup: domain-restricted sharing and VPC Service Controls. Using either one is enough reason to hold off on linking projects. The engineer's first move is a conversation with the vendor's Anthropic account team, before any setup work begins. The vendor's Google Cloud account team can help too.